**Lab exercise: give a new end user a vault (Claude Managed Agents, Go SDK)**

*Background.* In Claude Managed Agents, an agent declares its MCP servers without any authentication. Credentials for those servers are stored in a vault, and a session attaches vaults by ID. The Go SDK (`github.com/anthropics/anthropic-sdk-go/v2`) exposes these calls under `client.Beta`.

*Task.* A user called Alice has connected Slack to your application, where her ID is `usr_abc123`. Create a vault that you can trace back to her, then store her Slack token in it.

*Solution, part one.* Put her name in `DisplayName` and your own identifier in `Metadata`:

```go
vault, err := client.Beta.Vaults.New(ctx, anthropic.BetaVaultNewParams{
    DisplayName: "Alice",
    Metadata:    map[string]string{"external_user_id": "usr_abc123"},
})
if err != nil {
    panic(err)
}
```

*Solution, part two.* Call `client.Beta.Vaults.Credentials.New(ctx, vault.ID, ...)` with `anthropic.BetaVaultCredentialNewParams`. Its label is written `DisplayName: anthropic.String("Alice's Slack")`. Compare the two labels: the vault's is a bare string, and the credential's goes through `anthropic.String`.

The `Auth` field takes an `anthropic.BetaVaultCredentialNewParamsAuthUnion`. Fill its `OfMCPOAuth` variant with a pointer to `anthropic.BetaManagedAgentsMCPOAuthCreateParams`, which states the server the token belongs to (`MCPServerURL: "https://mcp.slack.com/mcp"`) alongside `AccessToken`, `ExpiresAt` and `Refresh`.

*Follow-up.* Name the two remaining lifecycle calls. `client.Beta.Vaults.Credentials.Update` rotates a credential, and `client.Beta.Vaults.Archive(ctx, vault.ID, anthropic.BetaVaultArchiveParams{})` archives the vault.